# Pull request: fix the fallback list after adding per-message effort

**Background.** Our Claude API assistant runs on Claude Sonnet 5.5 with server-side fallback (beta header `server-side-fallback-2026-07-01`), which retries a request on another model when a safety classifier refuses it. Our `fallbacks` list named Claude Sonnet 5. The previous change introduced per-message effort, and the list is no longer valid for those requests.

**Cause.** Per-message effort is a `system` message, so the rule for mid-conversation changes governs it: every listed model has to support `system` messages. Claude Sonnet 5 doesn't.

**Why unrefused traffic is affected.** The API checks a request against all named models before the first one runs. Once settings resolve, the request has to be valid as a direct request to each of them. The same check covers forced tool use (each model must accept it), async tools (each must support them), and images marked `"oversized_image": "error"`, whose error gives a target size that fits every listed model.

**Rejected fix.** We can't strip the `system` message for one entry. An entry accepts only `model`, `max_tokens`, `thinking`, `output_config`, and `speed`, and another key is a 400 error. `messages`, `system`, `tools`, and `tool_choice` reach each attempt unchanged.

**Change.** Claude Sonnet 5 is removed from the list for these requests. Reviewers should confirm that the replacement list:

1. Holds 1 to 3 entries, since any other count is a 400 error.
2. Names only permitted fallback models of the requested model.
3. Has no duplicate and no repeat of the requested model after aliases resolve.
4. Is in the intended order, because entries run in sequence with one attempt each.

**Note.** A different model behaves more quietly: Claude Opus 4.8 ignores per-message effort and returns no error.